An online bookstore already lets Claude search its internal order system and now wants to add a returns service under a new hostname. The operations lead starts booking a restart window, expecting the certificate swap to need one.

The swap needs no restart. On an MCP tunnel in Claude Enterprise with your own certificates, the proxy loads a new server certificate while running. The same renewal procedure serves both for adding a hostname and for replacing a certificate before its expiry date:

1. From your certificate authority (CA), issue a new `tls.crt` and `tls.key` that meet the server certificate requirements.
2. Check the certificate for trust, hostnames and key, and continue only if it passes.
3. Write both files to each install of the tunnel.
4. Read the `mcp-proxy` log on each install and confirm that it shows `TLS certificate reloaded` within 2 minutes of writing the files.